Connect a handful of MCP servers to a Claude agent and the request can end up holding hundreds of tool definitions. The Claude API treats all attached definitions as input, turn after turn, whether Claude calls those tools or not. To stop paying for the unused ones, have definitions load on demand: add tool search to the request and flag the extra tools with `defer_loading`.